**Q: We're on AWS and torn between Bedrock and Claude Platform on AWS for Claude Managed Agents. What's the practical difference?**

Claude Platform on AWS, which Anthropic operates, matches the first-party Claude API on status here: Managed Agents and self-hosted sandboxes are both available in beta. Amazon Bedrock offers Managed Agents in beta as well, but through a different SDK client and with fewer features, and it has no self-hosted sandboxes at all.

So if you need self-hosted sandboxes, Bedrock is out, and your choices are Claude Platform on AWS or the Claude API. In case other clouds come up in the discussion, neither Google Cloud Vertex AI nor Microsoft Foundry supports Managed Agents or self-hosted sandboxes.